# At most a day's wait, but not every request is sure to finish

After 24 hours a developer can access the output of a batched Claude job even if some of its messages never completed. If every message finishes sooner, access begins at that earlier time. Reaching the 24-hour mark with expired requests becomes more likely when processing slows, which can result from current demand or from how many requests the developer has sent. This timing rule belongs to the Message Batches API.